**Set `desktopSessionCleanupPeriodDays` to 7. Two-week-old Code tab transcripts still around. Why?**

Two limits have to pass, not one. `desktopSessionCleanupPeriodDays` is the Claude Code age limit for transcripts of sessions started or last continued in Claude Desktop's Code tab. Claude Code deletes such a transcript only when its modification time is older than both that limit and the general retention setting, `cleanupPeriodDays`. If `cleanupPeriodDays` is at its default of 30, a value of `7` still keeps transcripts for 30 days.

Timing also matters when you first turn the limit on. Counting from the day it takes effect, transcripts of old sessions the Code tab already lists can remain for up to the longer of the two periods. Covering those listed sessions requires Claude Desktop v4.16336.0 or later.